**Self-test: scope and routing for a Claude Opus 5.6 migration**

Answer each item before reading the response beneath it.

**1. A service runs an Opus model older than Claude Opus 4.1. Which list of changes applies?**
The one for Claude Opus 4.1. Earlier Opus models borrow its changes and its migration checklist to reach Claude Opus 5.6.

**2. A service runs a Sonnet model older than Claude Sonnet 5. Can it go straight to the Claude Opus 5.6 steps?**
No. It follows the Claude Sonnet migration guide first.

**3. An agent runs on Claude Managed Agents. Do the Messages API migration steps for Claude Opus 5.6 cover it?**
They don't. Claude Managed Agents has separate steps for moving an agent to a new model.

**4. Which of these platforms needs an ID other than `claude-opus-5-6`: Claude Platform on AWS, Claude Models on Google Cloud (Anthropic managed), Claude Models on Google Cloud (Google managed), or Amazon Bedrock's `bedrock-runtime` endpoint?**
Only the last. The first three share the Claude API's ID. `bedrock-runtime` takes `global.anthropic.claude-opus-5-6`, where `global` allows AWS to route requests worldwide.

**5. An app on Claude Opus 4.5 calls a regional endpoint of Claude Models on Google Cloud (Google managed). Is the new ID enough?**
No. Regional endpoints there don't serve Claude Opus 5.6, so the app has to call a global or multi-region endpoint. Migrations from Claude Opus 4.6 and 4.1 include the same step. The ID is also only one part of the work, since requests that succeed on the old model can return 400 errors on Claude Opus 5.6.